Noor tests desktop software on a Mac and has just set up computer use in Claude Code. After updating, she notices that typing seems slower and that an action was refused, and she asks whether something is broken.

Both effects match a change in Claude Code 2.1.332, which updated computer use on macOS to newer safety rules. Under those rules some actions are refused and typing can be slower.

The release brought two other improvements to the feature. During setup, the Screen Recording permission prompt can now restart Claude Code and resume the chat, which helps Noor when she configures a second Mac in the middle of a conversation. Computer use also takes less context until Claude uses it.